Onboarding each new team to Claude Cowork during an enterprise rollout follows a repeatable pattern. Administrators identify 2–3 high-value delegation workflows for the team, appoint a local champion (an enthusiastic adopter who drives peer adoption), and deliver tailored onboarding through department-level enablement sessions. On the technical side, expansion means adding role-based access control (RBAC) groups progressively and enabling additional connectors, the links to apps and services, according to each team's needs.